Retries for Managed Agents webhooks are limited to three attempts in total, counted per endpoint and per event. Between attempts, Anthropic waits using jittered exponential backoff, with delays between 5 and 120 seconds. One case gets no retry: a response that triggers auto-disable, the mechanism that turns an endpoint off automatically. A `3xx` redirect is an example, since it disables the endpoint on the first attempt.